An organization that already runs an IT service management (ITSM) system has two options described in one Claude Marketplace listing. It can keep the existing system and set up a bi-directional sync, or it can manage its requests, incidents, problems, changes, and assets in the new platform. The platform offering that choice is Serval, powered by Claude, whose listing sums it up as "Replace or extend your ITSM."